**Sending messages and listing models through a default Claude for M365 gateway**

Two jobs fall to an LLM gateway when the Claude Office add-ins use their default API format: carrying messages to Claude and reporting which models are available. Messages go to `POST /v1/messages`, which handles streaming replies as well as non-streaming ones. The model list comes from `GET /v1/models`. Both endpoints are required for the Anthropic format, which appears in the add-in manifest as:

```
gateway_api_format: anthropic
```